The prerequisites for the Google Cloud example deployment of Claude apps gateway include:

- A GCP project with billing enabled and permission to create the example's resources
- The `gcloud` CLI, authenticated with `gcloud auth login`
- Docker installed locally
- Access in Model Garden to the Claude models you need
- A TLS hostname for the gateway, typically an internal DNS name pointing at the load balancer

Choosing GKE instead of Cloud Run adds two more items: `kubectl`, and a GKE cluster on the VPC that the example creates for the gateway.